# `ant apply` or a setup script: two ways to own a Claude Managed Agents agent

An agent in Claude Managed Agents (beta) is a stored configuration that sessions reference by ID, so something has to create it and remember that ID. That work should stay out of the hot path. Code that calls `agents.create()` on each invocation piles up orphaned agents and pays the create latency for nothing. Two arrangements avoid this.

| | File synced with `ant apply` | Guarded setup script |
|---|---|---|
| Definition of the agent | A version-controlled file | Arguments to `agents.create()` |
| How it is created | `ant apply`, a command of the `ant` CLI | A setup script or an `if agent_id is None:` block |
| Where the ID is kept | `claude-lock.json`, written by `ant apply` | A config file, environment variable or secrets manager |
| What each run does | Loads the ID, calls `sessions.create()` | Loads the ID, calls `sessions.create()` |
| How behavior is changed | Edit the file, re-run `ant apply` | `POST /v1/agents/{id}` |

The runtime row is identical, so the choice affects only setup and later changes.

The last row carries a warning. The two update paths should not be mixed on one agent. If an agent is managed with `ant apply` and someone updates it outside the files, for example with a direct `POST /v1/agents/{id}`, the next `ant apply` refuses to run. In both arrangements, a change in behavior is an update to the existing agent, and creating a second agent is the wrong tool for it.